# What "a different conversation" means in the thinking block error

In the Claude API's 400 error saying a thinking block "is bound to a different conversation", the phrase refers to content: what precedes the block differs from what preceded it when Claude produced it. The error comes from the prefix check of preserved thinking, on models such as `claude-sonnet-5-5` and `claude-opus-5-5`. That check makes no comparison of sessions or users, so the wording is not a report that the block came from someone else's session.